Before a renewal call, an account executive at a software company usually pastes customer notes into Claude by hand. His company already keeps its customer records in Day AI, a CRM that turns emails, chats and meetings into structured data, and he wonders whether Claude could read those records itself.

The Day AI Connector does that. Its listing in the Claude marketplace on claude.com says to use the Connector "to give Claude direct access to your richly-structured customer data." Day AI's listing says this access enables intelligent automation and decision-making grounded in real customer context. For the account executive, the copying step is replaced by a connection to the data in Day AI, set up by choosing Add to Claude on the listing page.